The operations lead at a software startup keeps a spreadsheet of every tool the marketing team can call from Claude. A colleague wants to add something for studying the company's search performance, and the lead needs the exact tool names on the analysis side before updating the sheet.

The plugin in question is Conductor, an MCP server in the Claude marketplace on claude.com that retrieves proprietary metrics on a brand's visibility, sentiment and rankings on traditional and AI search engines. Its listed tools include four whose names end in `insights`, plus `tracked_configs`:

```
ai_brand_insights
ai_citation_insights
keyword_insights
ai_query_fan_out_insights
tracked_configs
```

Three more begin with `pages`:

```
pages_discovery
pages_detail
pages_trends
```

These eight are only part of Conductor's list, which also has tools named for content briefs, drafts, internal links and content profiles. The lead records the eight names exactly as written.